Other model providers don't accept the credential that a Claude Code self-hosted session uses for inference, since it is an OAuth token issued by Anthropic. For that reason, a wrapper script on a self-hosted runner (Team and Enterprise public beta) shouldn't redirect the child process to another API address. The control plane supplies the address for each session, normally as `https://api.anthropic.com`, and the variable to leave untouched is `ANTHROPIC_BASE_URL`.